Not every finding in a clinical note belongs to the patient. Some describe a relative, as in "Mother with breast cancer.", and these receive the value `family_member`. Others describe a donor, a fetus or some other non-patient and receive `other`. Findings that the note does not attribute to anyone else keep the default, `patient`. These are the values of the `experiencer` axis, which the clinical-note-extract skill in Anthropic's anthropics/healthcare GitHub repository uses as one of its three assertion axes.